**Q: I called `transform_schema()` on my Pydantic model in the Anthropic Python SDK and expected Claude's answer. All I got was a schema. Did I pass the wrong kind of input?**

The input was fine: `transform_schema()` from the `anthropic` package accepts a Pydantic model as well as a raw JSON schema. What you got back is also correct. The function prepares a schema for structured outputs (the Claude API feature that makes the response follow a JSON schema) by moving unsupported constraints into field descriptions, and it returns the transformed schema without sending anything.

That is how it differs from `client.messages.parse()`, which sends the schema to the API. With `transform_schema()`, you can inspect and edit the result, then send it yourself through `client.messages.create()` in `output_config.format`.